**Q: Enterprise Admin Console deployment of Claude for M365. Can a model request be tied to a specific member?**

It depends on which part of the request you mean. For members of a deployment managed from the Enterprise Admin Console, the identifiers on model requests include no account ID and no email address, even though those members sign in with a Claude account.

The token is a separate matter. With Microsoft sign-in, the token that the add-in sends to your organization's gateway or Foundry resource identifies the member. The absence of an account ID and email address among the identifiers therefore doesn't make a request anonymous to that gateway or resource.